**Review comments on a rollout plan for a new MCP extension**

A contributor drafted this plan for a Model Context Protocol (MCP) extension. The comments check it against SEP-3392 (created 2026-09-25), the Final proposal under which an extension starts Experimental, may advance to Beta, and then becomes Stable or is promoted into the core specification.

```
1. File an Extensions Track SEP to start the experiment.
2. When the design settles, move straight to specification/stable/<name>.
3. Reach Stable, since core promotion requires it.
4. File another Extensions Track SEP to join the core specification.
5. Keep approving changes as Extension Maintainers afterwards.
```

**Line 1.** A SEP (a formal MCP proposal) isn't the entry route here. The Experimental stage begins when an Extension Maintainer adds the extension to an `ext-<area>` repository, or when any Maintainer creates an `experimental-ext-` repository.

**Line 2.** This is blocking. Skipping Beta falls under a MUST NOT. The single exception is a waiver from the Core Maintainers, granted by a recorded vote. Without that vote, add a Beta step.

**Line 3.** The premise is wrong. Promotion to core can start from either Beta or Stable.

**Line 4.** The track is wrong. Joining the core specification requires a Standards Track SEP. The plan should also show the extension's new location, `specification/archived/<name>`.

**Line 5.** Approval authority passes to the Core Maintainers after promotion, and changes follow the core specification's rules.

**General.** For each step, state which protocol changes are allowed, who approves them and what stability implementers can expect, since the stage determines all three.